A plugin author who wants Claude Code's UI to show a readable label such as "Deploy Tools" instead of the raw identifier sets `displayName` in `.claude-plugin/plugin.json`, the plugin's manifest. That string is optional and plays no part in namespacing. Components are grouped under a different value, the kebab-case identifier such as `deploy-tools`, which goes in `name`. Of all the top-level manifest keys, `name` is the one a manifest must contain.